**What exactly is year-end-1099.md in Anthropic's Small Business plugin? Is it someone's real tax data?**

No, it uses sample data. The file `year-end-1099.md` is a reference example for the tax-season-organizer skill, one of the skills in Anthropic's Small Business plugin, which is published in the GitHub repository anthropics/knowledge-work-plugins. Its scenario is a made-up owner of a digital marketing agency, Marcus, who asks Claude: "I need to send out my 1099s — can you pull together a list of who needs one?" The example then works through that request for tax year 2024, using invented vendors and payment amounts, and ends with the prep list delivered to the owner. The file sits at `small-business/skills/tax-season-organizer/reference/examples/year-end-1099.md`.